Usage logs from a woodworking assistant show that most of what Claude generates is thinking, whether the user asks for a board's metric width or for a cut list that wastes the least plywood.

When thinking makes up most of the output, the Claude API lever is lower effort. Where turns differ, effort can be set per message, so the unit conversion runs at lower effort than the cut-list turn. Turning thinking off entirely is also available, and it is the steepest trade.

Both options give up capability directly, so the project's eval has to show that quality held, cut lists included. The timing check has two parts: the typical wait and the slow tail, meaning the slowest few tasks. The developer looks at each, since the two respond to different levers.